**So the lesson from Anthropic's test selection rewrite is stay stateless and be wary of singletons?**

That's correct, with one qualification. Sachin Malhotra's September 14, 2026 article on scaling Anthropic's test impact analysis service advises keeping state out of the process from the start. He would also avoid running any critical service as a single instance, unless you can measure it and any canary changes. His reason is that CI "is evolving too quickly to proceed any other way." Anthropic's original service, which selected the tests for each pull request, ran as a single process; the redesign used stateless workers writing to an in-memory data store.